**Is there a shortcut for kicking off work in Claude Managed Agents, or is it always "create, then message"?**

Both patterns work. A session in Claude Managed Agents (beta) is an instance of your agent inside an environment. The two-step route creates it with one request and starts work with a second request that sends a user event. The one-step route passes a non-empty `initial_events` list at creation. The agent loop then starts within that create call, and the session is born in the `running` status with nothing further to send. In the Python SDK:

```python
session = client.beta.sessions.create(
    agent=agent.id,
    environment_id=environment.id,
    initial_events=[
        {
            "type": "user.message",
            "content": [{"type": "text", "text": "Summarize the README."}],
        },
    ],
)
```

On Amazon Bedrock, most standard session samples need changes.